When an agent answers a question over several API calls, its events arrive grouped by call, so code has to step through calls first and events second. That two-level layout is how the beta tool runner, the Claude SDK helper that automates the tool-use loop, delivers output in streaming mode. It applies in six languages: Python, TypeScript, C#, Go, Java and Ruby. Ruby expresses the two levels as blocks, with one `stream` per turn:

```ruby
runner.each_streaming do |stream|
  stream.each do |event|
    case event
    when Anthropic::Streaming::TextEvent
      print event.text
    end
  end
  puts
end
```